Recording a skill in Cowork in Claude for Mac captures everything on the screen for the whole session, plus anything the user says. Before starting, the user should close any files, apps, or conversations that they don't want captured. During the recording, they should not type passwords or secrets, and they should not display sensitive information or private conversations. The feature, which turns a demonstrated task into a proposed skill, is on the Pro, Max, Ultra, and Team plans.